# Test plan: a Python reader for multi-record JSON from Claude Sonnet 5.5

The module under test handles Claude API responses in which Claude Sonnet 5.5 was asked in the prompt for several JSON records, one per line. The caller joins the response's `text` blocks, and only those, into `text`.

```python
import json
import re

DECODER = json.JSONDecoder()
SEPARATORS = re.compile(r"[ ,\r\n]*")

def last_run(text):
    run, pos, prev_end = [], 0, None
    while pos < len(text):
        if text[pos] not in "{[":
            pos += 1
            continue
        try:
            value, end = DECODER.raw_decode(text, pos)
        except json.JSONDecodeError:
            pos += 1
            continue
        if prev_end is not None and SEPARATORS.fullmatch(text[prev_end:pos]):
            run.append(value)
        else:
            run = [value]
        prev_end = pos = end
    return run
```

**Cases to cover**

1. *Records on consecutive lines.* All are returned, because only spaces, commas or line breaks separate them.
2. *A draft, a sentence, then the final records.* Only the final run survives. Claude Sonnet 5.5 occasionally writes a draft first, which is why a span from the first `{` to the last `}` is wrong: it would capture both.
3. *A record containing an array.* It counts once, since scanning resumes at the end of each parsed value.
4. *Missing fields.* The caller retries once.
5. *`stop_reason` is `"max_tokens"`.* The caller treats the response as failed.

In Anthropic's testing, parsing the last JSON value this way made nearly every response usable and left accuracy unchanged.

Case 5 also applies to code paths that use structured outputs, where the response text is JSON matching a schema. At `low` and `medium` effort Claude Sonnet 5.5 occasionally keeps thinking up to `max_tokens` there, and it almost never does so at `high` and above. Assert that such a response is rejected and retried even when its text is valid JSON. Size `max_tokens` for thinking plus JSON, and no higher than one attempt should cost.